**What TypeScript code can do with an organization's API keys**

An organization's API keys can be listed, read one at a time, and updated through Anthropic's TypeScript SDK; creating and deleting keys are not among the listed operations. A listing arrives as an `APIKeysPage`, while a single read or an update answers with an `APIKey`. Updates use POST. The methods are `list`, `retrieve` and `update` on `client.organization.apiKeys`.

```ts
// GET /v1/organizations/api_keys
client.organization.apiKeys.list({ ...params })
// GET /v1/organizations/api_keys/{api_key_id}
client.organization.apiKeys.retrieve(apiKeyID)
// POST /v1/organizations/api_keys/{api_key_id}
client.organization.apiKeys.update(apiKeyID, { ...params })
```